**Reliability of the Managed Agents event stream**

The event stream of a Claude Managed Agents session, opened in the Python SDK with the beta method `client.beta.sessions.events.stream`, is not guaranteed to last for a whole turn. It can fail, and it can also end early with no error at all. A finished `for event in stream` loop therefore doesn't show that the agent is done. The client has to reconnect, as many times as needed, until it reads the status event that ends the turn.